A build script at an insurance broker uploaded a new plugin zip but wrote the wrong checksum into the catalog. The administrator worries that staff have lost all their plugins.

The broker uses an HTTPS-hosted plugin marketplace for Claude Desktop on 3P (third-party), where `marketplace.json` lists each plugin's zip archive with a `sha256` digest. Claude Desktop verifies that digest before unpacking. An archive that fails to download or fails the digest check isn't installed, the marketplace's other plugins stay available, and a device that already has the plugin keeps the earlier version. Older installations behave differently: before Claude Desktop 19.39161.0, one failed archive makes the app install nothing from that fetch and retry on the next sync. The administrator corrects the `sha256` value so that it matches the uploaded zip.